**"Pull all financial data for Tesla, Ford, and GM" and a focused alternative**

The prompt "Pull all financial data for Tesla, Ford, and GM" could make Claude return thousands of data points, irrelevant metrics among them, which makes focused analysis difficult. A focused version states the metrics, the period and the purpose: "For Tesla (TSLA), Ford (F), and GM, retrieve only automotive revenue and gross margins for the last 4 quarters to compare operational efficiency." Claude then retrieves just what the operational comparison requires.